An attacker starts a sign-in in your app, forwards the authorization link to a victim, and waits. The victim approves, your server receives the callback with the expected `state` value, and the attacker's polling app gets a session as the victim. Checking `state` fails to stop this because it says nothing about which person clicked approve. The Sign in with Claude beta addresses waiting apps with one rule: the device that starts the sign-in must also finish it, so the back end should not receive the callback and pass the result along.